**Routines in Claude Tag after a workspace is disconnected**

Routines in Claude Tag, which runs `@Claude` in Slack, fare differently after a workspace is disconnected depending on where they were created. Those a person set up in a one-to-one direct message with Claude belong to that person's account and keep running. Those set up in the workspace's channels are deleted, along with the artifacts published from them, and that deletion can't be undone.